**Q: Zoom Video SDK in Unity: what order do things happen in?**

The Unity Video SDK skill in the partner-built Zoom plugin for Claude lays out a primary implementation path of five steps:

1. The backend generates a short-lived Video SDK token.
2. Unity initializes the wrapper objects and the event bindings.
3. Unity joins the session, supplying a session name and a user identity.
4. Unity updates the scene and UI based on SDK callbacks.
5. Unity leaves the session and disposes of the wrapper resources cleanly.

Only the first step belongs to the backend, and Unity handles the other four. "Wrapper" here means the Zoom Video SDK wrapper that is integrated into the Unity project. The plugin lives in Anthropic's knowledge-work-plugins GitHub repository.